About 50 or more cases per slice of interest, with confidence intervals shown next to the point estimate, is a reasonable goal for stably comparing closely matched systems. Sets below that size call for several trials per example and a reported spread. An early eval can usually begin with twenty to fifty realistic examples that run quickly, since the differences that matter at that stage are large compared with noise, and it should grow as the product matures. These figures come from the eval-audit-and-sweep skill's audit checklist in Anthropic's cwc-workshops repository, under "Dataset size vs. effect size."